An organization's Anthropic account team is a contact for cases where Anthropic's Compliance API can't be turned off through self-service, and Anthropic support (https://support.claude.com) is the other. Normally the **Compliance API** toggle from setup turns the API off. A known case where that isn't possible is a Claude Console organization with Enterprise Frontier Safeguards, since Safety Cases and Access Transparency need the Compliance API.